If an unsigned-request token for Claude in Amazon Bedrock stops working when the AWS session behind it ends, or once 12 hours have passed, it has reached its lifetime limit: the earlier of those two events applies. The same kind of token won't work outside the AWS region of its generation, and it carries its generating IAM identity's permissions. These properties describe the short-term bearer token, a type of Amazon Bedrock API key.